A key-policy problem on a customer-managed encryption key surfaces at attachment time on Claude Platform on AWS. The platform checks the key against the specific Workspace while attaching it, so the request that attempts the attachment is the one that returns the error. That request is Update Workspace (`POST /v1/organizations/workspaces/{workspace_id}`) with the key supplied in its `external_key_id` body parameter.